**Worked example: counting entries in the Claude 4 Invite Contest**

Consider Priya, an adult Pro plan user in Ireland who took part in the Claude 4 Invite Contest, a referral sweepstakes whose prize was four months of the Max plan. An entry was one chance in the random drawing.

Priya opened Claude on her phone and copied her unique referral link from the in-app banner in the bottom left corner. The same banner was shown on desktop. She sent the link to her family and also posted it on social media, which the contest permitted.

Her link produced these results:

- Six relatives who were new to Claude signed up through the link, and each sent a message.
- Three strangers from social media signed up as new users and sent a message.
- Two friends signed up through the link but never sent Claude anything.
- One cousin signed up without using the link and chatted with Claude.

An entry required a unique new user who both registered through the link and sent at least one message. The relatives therefore gave Priya six entries and the strangers three. The two silent friends earned her nothing, and neither did the cousin. Her total was nine.

Those nine entries did not reset overnight, because entries built up across the whole 10-day duration of the contest. Further successful referrals would have improved her chances, up to the ceiling of 100 entries. Had 130 qualifying people joined through her post, she would have held 100.

No total guaranteed a win, since 10 winners were picked at random each day in drawings from May 27 to June 4.